**Valid values for `event_deltas[]` on the Bedrock thread stream?**

*What can I pass, and can I ask for more than one?*

On Stream Session Thread Events in the Managed Agents beta on Amazon Bedrock, `event_deltas[]` is the query parameter that turns on previews of events still being produced. Its type is an array of `BetaManagedAgentsBedrockDeltaType`, which has two values: `agent.message` and `agent.thinking`. You can give one or more event types, and the parameter may be repeated:

```
GET /anthropic/v1/sessions/{session_id}/threads/{thread_id}/stream?event_deltas[]=agent.message&event_deltas[]=agent.thinking
```

The stream sends previews only for the types you request. If you pass `agent.message` alone, you get no `agent.thinking` previews.